`$client->beta->sessions->resources->delete()` detaches a resource, such as an attached file, from a Managed Agents session. In the Claude PHP SDK, where the method sits in the beta namespace, it takes two identifiers. The resource ID comes first as the positional argument, and the session ID follows as the named argument `sessionID`.

```php
$client->beta->sessions->resources->delete($resource->id, sessionID: $session->id);
```

Here `$resource` is the resource to remove and `$session` is the session that it is attached to.